**What does "Who reviews flagged cases?" control in the organization policy?** *I thought a policy could only cover storage and keys.*

It covers review as well. In **Policy for new workspaces**, the optional organization-wide policy for Enterprise Frontier Safeguards (EFS, in beta on Claude Platform), the choice under **Who reviews flagged cases?** lets you require that Anthropic Human Review is on or that it is off for new workspaces. Keep in mind that a workspace using EFS always has Anthropic Human Review off, which makes your organization responsible for reviewing the Safety Cases that Anthropic sends. You reach the policy from the Claude Console's Data retention page after selecting **Organization**. Existing workspaces aren't changed by it.